`cmek_not_ruled_out` is returned with `400` by the Claude Tag API (beta, Claude Enterprise organizations only) on a request that adds to a Bundle. An organization gets it when it is approved for a customer-managed encryption key (CMEK) or has a setup in which Anthropic cannot rule out such a key. For these organizations, requests that only remove are allowed. An organization that already uses CMEK can also receive this code.